Renée, who maintains a game's build tooling, wrote a check that should refuse folders lacking a certain manifest. She runs `/add-dir`, the folder is added instantly, and her check seems to finish some time later with no effect.

That behavior follows from how Claude Code treats DirectoryAdded, the hook event for working directories added mid-session through `/add-dir` or the SDK's `register_repo_root` control request. Claude Code does not wait for the hook. The add completes right away, and the hook runs in the background with the 600-second default timeout.

Because the directory is already added by the time the hook starts, these hooks have no decision control and cannot block anything. A `continue` field in their JSON output is discarded. The event suits follow-up work, such as installing dependencies, which can take place while the session carries on.